A volunteer who maintains an open-source mapping library spends most evenings reading other people's proposed changes and wonders whether a tool that large companies use for this chore would also suit a community project. CodeRabbit is aimed at both groups. It is an AI-powered code review platform that uses Claude, through the Claude Platform, to analyze code and give feedback to development teams. According to Anthropic's case study on the company, CodeRabbit's mission is to accelerate software development by automating code review processes, and the organizations it sets out to serve range from open-source projects to Fortune 500 enterprises. The stated aim is to let teams ship higher quality code faster while maintaining rigorous standards. A small volunteer project therefore sits at one end of the range that CodeRabbit's mission names, with the largest enterprises at the other end.